Because his sales team dials in from many countries, Diego wants a script that sets the link to worldwide phone numbers for each colleague who has a TSP account in Zoom. He guessed that `tsp:update:tsp_account` would cover it. The Zoom plugin's granular scopes reference, part of the partner-built plugin in anthropics/knowledge-work-plugins, assigns a different scope. The endpoint is "Set global dial-in URL for a TSP user," and it lists three options:

```
tsp:update:tsp_settings
tsp:update:tsp_settings:admin
tsp:update:tsp_settings:master
```

The resource is `tsp_settings`. The scope Diego guessed belongs to a separate endpoint, "Update a TSP account." For his script he should choose the plain `tsp:update:tsp_settings` or one of its `:admin` and `:master` variants.